Where a legal team keeps its files determines which connector to add so that Claude can read them. For memos and agreements stored in SharePoint or OneDrive, add Microsoft 365. Teams that file by matter in iManage add the iManage connector. To let Claude look up a signed agreement, such as an existing NDA with a counterparty, connect Ironclad, and for agreements sent or signed through Docusign, connect Docusign. A team on NetDocuments should look in the Claude for legal collection, which lists it along with other connectors.